**Q: In what ways can a smaller Claude model end up slower than the bigger one it replaced?**

A smaller Claude model usually has two advantages: a shorter time to first token (TTFT, the wait before the response begins) and a higher output speed. It can lose that lead in three ways.

1. It writes several times as many tokens, so faster generation still finishes later.
2. It takes more calls to complete the same task.
3. It thinks before its first output, so the first visible output arrives later even though TTFT is shorter.

Check for all three on your own eval, and judge the candidates by seconds per completed task, with output tokens per task alongside.